**I've got gcloud installed but I'm unsure what credentials to use when archiving a Claude agent on Google Cloud. Does my Anthropic API key go in the header?**

The Google Cloud (Anthropic managed) example for the beta Archive Agent endpoint of Managed Agents uses a Google access token as the bearer value, produced by `gcloud auth application-default print-access-token`:

```bash
curl https://claude.googleapis.com/v1/projects/$ANTHROPIC_GOOGLE_CLOUD_PROJECT/locations/global/workspaces/$ANTHROPIC_GOOGLE_CLOUD_WORKSPACE_ID/invoke/v1/agents/$AGENT_ID/archive \
    -X POST \
    -H 'Content-Length: 0' \
    -H 'anthropic-version: 2026-10-21' \
    -H 'anthropic-beta: managed-agents-2026-04-01' \
    -H "Authorization: Bearer $(gcloud auth application-default print-access-token)"
```

Alongside the token, the request sends `Content-Length: 0` for its empty body, the API version `2026-10-21` and the beta value `managed-agents-2026-04-01`.